The IAM policy on Claude Platform on AWS determines who can manage telemetry destinations, the OTLP endpoints that receive OpenTelemetry spans of API activity. Admin API requests for destinations are signed with your AWS credentials and sent to `https://aws-external-anthropic.{region}.api.aws`. The Region in that URL matters for scope: a request can include only those workspaces of your AWS account that are in the Region the request goes to.